**Bare `$CLAUDE_PROJECT_DIR` in a PowerShell hook**

The bare spelling `$CLAUDE_PROJECT_DIR`, with neither braces nor the `$env:` prefix, must not appear in a Claude Code PowerShell hook (a command hook with `"shell": "powershell"` on Windows). PowerShell resolves it to `$null`, so the script path is left without its project-root prefix. Write one of the supported spellings instead.

```text
$CLAUDE_PROJECT_DIR        wrong: resolves to $null
${CLAUDE_PROJECT_DIR}      works
$env:CLAUDE_PROJECT_DIR    works
```